The `dangerouslyAllowBrowser` setting turns on browser support in Anthropic's SDK for the Claude API. It is set to `true` in the SDK instantiation, meaning the point in the code where the SDK is created:

```
dangerouslyAllowBrowser: true
```

Anthropic added this support on August 22, 2024. The change on the API side was that Claude API responses began to include CORS headers.